**Q: I'm a grad student and my experiments gave me a list of candidate targets. Is Claude's Open Targets connector an industry-only tool, or could it help me see how my list stacks up?**

You can use it. Academic researchers at every level are among the intended users of the Open Targets connector for Claude, and your situation matches its main academic use, which is contrasting your own data against data that already exists. For a list of targets you generated yourself, you can ask Claude to show the association evidence and the prioritization analyses held in the Open Targets Platform, a resource that scores target-disease associations from publicly available datasets.